A platform engineer at a travel-booking company is writing an infrastructure template that registers encryption keys with the Claude API. Out of habit she adds a location variable with several continents as options, as she does for other cloud resources.

The matching parameter on `POST /v1/organizations/external_keys`, the endpoint that creates a CMEK external key config, is `geo`. It sets the data residency geo, which selects the region the key is used in. The parameter is optional, and `us` is the only supported value, so her variable needs no list of choices. She can send `"geo": "us"` or leave the parameter out. It sits at the top level of the body, separate from the AWS `region` field inside `provider_config`.

```json
{
  "provider_config": {
    "type": "aws",
    "kms_arn": "arn:aws:kms:us-east-1:111122223333:key/abcd1234-5678-90ab-cdef-000011112222"
  },
  "geo": "us"
}
```